**Q: In what order does Claude's prompt cache read my request, and where does the cached part stop?**

Prompt caching on the Claude API works on a prefix that runs through `tools` first, then `system`, then `messages`. It ends at the block carrying `cache_control`, and that block is included. The entry is everything from the beginning of that sequence through the marked block, never the marked block by itself. So a breakpoint inside `messages` also covers the tool definitions and system prompt ahead of it. When a request arrives, the system checks whether a recent query already cached that prefix. On a miss, the full prompt is processed, and the prefix is cached once the response starts.